# One customer's approval, followed from click to landing

Linked billing, a beta feature on the Claude API, lets a product's customers pay for its Claude usage through their own Claude organization. Following one customer, Priya, through her approval shows what each part of the product's OAuth app registration does.

Priya begins inside a meeting-notes product called Quillnote. The product redirects her browser to the approval page, and that redirect carries the app's client ID. This identifier starts with `clid_`, sits at the top of the app's page in the Claude Console, and is public. It accompanies every request to `auth.claude.com`, which is Anthropic's authorization server.

When she is asked to approve, Priya sees the app's name. "Quillnote for Claude" puts the product first, as a name should. A name can't open with "Claude", "Anthropic" or a look-alike, and "official" can't stand next to either word. If Quillnote never uploaded a logo, she sees the app's initials. A logo has to be a square PNG or JPEG, 256 to 2,048 pixels a side and at most 2 MB, and it saves the moment it is uploaded. The homepage, entered on the **Appearance** tab, needs a click on **Save changes**.

After approval, her browser arrives at the redirect URI, an address inside Quillnote. That address must obey the redirect URI rules. The registration, made with **Create** on the OAuth apps page at platform.claude.com/customers/oauth-apps, is what ties it to the client ID.

One condition governs the whole sequence. A new app starts in testing, so until Quillnote's app is live, Priya can link it only if she is on its **Test users** list.